**Our team's home directories are on a shared network drive, and every so often Claude Code forgets someone's MCP servers or trusted folders. It's driving us a bit mad. Has anything been done about that?**

Claude Code 2.1.318 made two improvements for this setup. On shared network home directories, `~/.claude.json`, settings files and the stored login survive saves better: they are less often deleted, briefly emptied, or replaced by a near-empty or older copy. Separately, sessions on network file systems now look again when the configuration file is wrongly reported as missing, so fewer sessions start without your MCP servers and trusted folders. The changelog says "less often" and "fewer", so both changes reduce the problem without claiming to eliminate it.